**Total beginner here. After Claude calls an MCP tool, do I need another request to see what came back?**

You don't. With the MCP connector (beta), which connects Claude's Messages API to remote MCP servers, the response that shows the call also includes its output as an `mcp_tool_result` block:

```json
{
  "type": "mcp_tool_result",
  "tool_use_id": "mcptoolu_014Q35RayjACSWkSj4X2yov1",
  "is_error": false,
  "content": [{ "type": "text", "text": "Hello" }]
}
```

`tool_use_id` matches the `id` of the `mcp_tool_use` block for the call. `content` is an array of `text` blocks, joined by `image` blocks when you get images from tools. Images need `mcp-client-2026-11-21` as your only MCP header, the API can leave some out, and they reach Claude before your code inspects them, so connect only servers you trust.